# How to run async tools on a Messages API message thread

Async tools in the Claude Messages API let a tool call stay open across requests. A *running result* reports that a call is still in progress, a *late result* arrives for that call in a later request, and the *wait tool* is the tool that Claude calls to wait on running work. A message thread begins with a create request, and every request after it is a continue request.

1. **Put the wait tool in the create request.** Continue requests can't send `tools`, so the create request is the only place to declare it. If you forgot it, replay the conversation in a new create request that declares it. Because this changes `tools`, some models require you to leave out `thinking` blocks in the replay.
2. **Send results as new messages.** Running results and late results travel on a continue request like any other new message.
3. **Lead with the late result.** It belongs in the first message of the request, ahead of any text in that message. Anywhere else in `messages`, it can produce a 404 error or the `unexpected tool_use_id` error.
4. **Handle `thread_not_found` on every late result.** A continue request that carries a result can fail with a 404 error and this code, even on a thread you used a moment ago. Some threads accept no late results, and this error is the only sign of it.
5. **Keep your own copy of the conversation.** To recover, replay that copy in a new create request that includes the result. A create request takes every result that a request without `thread` takes. The replacement thread can also expire, and on some threads each request with a later result fails the same way again.